**Questions and answers: getting data out of Managed Agents session events in Java**

These answers apply to the Anthropic Java SDK, where Managed Agents sessions are reached through `client.beta().sessions()`. An event is one recorded step of a session, such as an agent message or a tool call, and it comes in several variants.

*Can I see what a session has done without opening a stream?* Yes. Polling is the alternative to streaming: iterate the auto-pager over the event list and call `type()` on each entry.

```java
for (var event : client.beta().sessions().events().list(session.id()).autoPager()) {
    System.out.println(event.type() + ": " + event);
}
```

*How do I read an event's id whatever its variant is?* The `id` field that all variants share is read from the raw `_json()` value, converted to a map.

```java
import com.anthropic.core.JsonValue;

Optional<Map<String, JsonValue>> obj = event._json().orElseThrow().asObject();
var id = obj.orElseThrow().get("id").asStringOrThrow();
```

*Where do event ids matter?* A reconnecting client uses them to skip events it has already seen. They also link a custom tool's result to its call: `customToolUseId` on `BetaManagedAgentsUserCustomToolResultEventParams` must be the id of the `agent.custom_tool_use` event being answered, such as `sevt_abc123`. A result is sent only after the event's `evaluated_permission` has been checked. An `ask` is confirmed before the tool runs, and a `deny` is never run or answered.

*How do I print what the agent wrote while streaming?* Test the variant, convert the event, and print the text of each content block that has some.

```java
if (event.isAgentMessage()) {
    event.asAgentMessage().content().forEach(block -> block.text().ifPresent(textBlock -> System.out.print(textBlock.text())));
}
```